**A review checklist for connection handling and security**

Ngozi leads a small engineering team and is reviewing a colleague's chatbot. It reconnects to its tool server for every question, skips closing on errors, and has the Anthropic key pasted into the code. The Model Context Protocol (MCP) tutorial "Build an MCP client" gives her the practices to ask for.

An MCP client should keep the connection open for as long as it needs the server, always close it afterwards, and handle server disconnections. In TypeScript, a `finally` block is one way to close it:

```typescript
} finally {
  await mcpClient.cleanup();
  process.exit(0);
}
```

The `cleanup()` method runs `await this.mcp.close()`.

Three security items complete her list. API keys should be stored securely in a `.env` file, responses from the server should be validated, and tool permissions should be treated with caution.